**`/plugin install imessage@claude-plugins-official`**

This command installs the iMessage channel plugin for Claude Code, a research preview channel that brings Messages texts into a running session on macOS. Run `claude` in your terminal first, then paste it at the Claude Code prompt:

```
/plugin install imessage@claude-plugins-official
```

A panel opens. Choose **Install for you (user scope)** so the plugin is present in all your projects. Installation has finished once `Plugin is now active.` appears. The plugin requires Bun.